Claude's MCP connector, currently in beta, gives Messages API requests direct access to tools hosted on a remote MCP server. Anthropic makes the MCP connection server-side, so the request describes the server and Claude calls its tools from there. A request needs the beta flag `mcp-client-2025-11-20` on `client.beta.messages.create(...)`, a server definition in `mcp_servers`, and an `mcp_toolset` entry in `tools` that references that server by name.